**Q:** Does `permissions.blockReadsOutsideWorkingDirectories` in Claude Code affect only shell commands, or Read and Grep too?

**A:** It affects both. When you set `permissions.blockReadsOutsideWorkingDirectories` to `true` in a settings file (Claude Code v2.1.257 or later), Claude's file tools, such as Read and Grep, refuse most reads outside your working directories. That comes on top of the limit on what sandboxed shell commands can read in your home folder and in common mount points such as `/mnt`.

The block has exceptions. The file tools refuse most outside reads, not all of them. Some files stay readable, including ones that Git and Claude Code need, and there are cases in which the block skips sandboxed commands.